The MuleSoft MCP server (MCP stands for Model Context Protocol), offered as a plugin in the Claude marketplace, lists eight tools whose names refer to policies or controls. Five mention policy: `apply_policy_to_instance`, `check_policy_conformance`, `create_automated_policy_strategy`, `delete_automated_policy_strategy` and `fetch_automated_policy_template`. Three mention control: `check_control_scope_targets`, `create_control` and `fetch_control_ruleset`. The listing gives the tool names without describing their parameters.